`UserMessageParam` is the Anthropic C# SDK type for a user message in a Claude API request, with the text in its `Content` property. Other Anthropic SDKs shape that message differently. Python and TypeScript use a plain object with a role and content. Go calls `anthropic.NewUserMessage` on a text block and places the result in a `[]anthropic.MessageParam` slice.

```csharp
new UserMessageParam { Content = "Explain photosynthesis." }
```

```python
{"role": "user", "content": "Explain photosynthesis."}
```

```go
[]anthropic.MessageParam{
	anthropic.NewUserMessage(anthropic.NewTextBlock("Explain photosynthesis.")),
}
```